A consultancy engineer, Rafael, looks after Claude accounts for two separate client organizations. He stored an identifier from the first client's list of caps, reused it for the second client, and found no match. He also mixed up two fields that share a name.

Both problems trace to how identifiers work in List Organization Rate Limits, the Claude API's beta organization endpoint `GET /v1/organizations/rate_limits`. An entry's top-level `id` identifies that rate-limit entry. It is stable within one organization, so Rafael can save it and rely on it for that client. It differs between organizations, so it does not carry over to the other client.

The second field, `group.id`, is the identifier of the rate-limit group itself and is distinct from the entry's `id`. Rafael now stores each entry's `id` alongside the organization it came from and keeps `group.id` in a separate column.